`BetaProjectTags` is the object returned by Get Project Tags, the Claude Admin API endpoint in beta for eligible Claude Enterprise organizations. It has three fields. `type` names the object type and is always `"project_tags"`. `claude_project_id` is the project's ID, to be treated as an opaque string. `tags` is a map of strings that holds the project's tags.

```json
{
  "claude_project_id": "claude_project_id",
  "tags": {
    "foo": "string"
  },
  "type": "project_tags"
}
```